**Remote Control is set up on my Mac. What do I actually click and type to get an iOS test going from a project?**

In Claude Desktop (v19.28495.0 or later), go to the **Code** tab, select **Projects** in the sidebar, and open or create a project. In the project's conversation, describe what to test and tell Claude to use Remote Control, since Claude works in the cloud by default in Projects and the simulator is on your Mac:

```text
Using Remote Control on my Mac, build the app and run it in the simulator to check the onboarding flow.
```

If Claude asks to work in your app's folder, allow it. The test shows in the iOS Simulator pane, in public beta on macOS. Team and Enterprise organizations need Remote Control on.